The 200-line / 25KB load limit in Claude Code covers one file only: `MEMORY.md`, the index of auto memory, where Claude keeps its own notes across sessions. CLAUDE.md files, which hold instructions you write, are handled differently. Claude Code skips a CLAUDE.md file that is larger than 4 MiB. Path-scoped rules (instructions that load only when Claude works with matching files) and CLAUDE.md files in subdirectories have their own, smaller per-file limit.